Pressing `←` in Claude Code moves the current session to the background, where it appears as a row in agent view (research preview). Version 2.1.203 changed what the key does when the session has subagents running. It began waiting for those subagents, whereas earlier versions restarted them after ten seconds.